**Strict frame reading in the srt-proxy decider protocol**

The decider protocol of `srt-proxy`, Anthropic Sandbox Runtime's standalone proxy, reads its length-prefixed JSON frames strictly. Any of the following breaks the protocol:

- bytes that are not UTF-8, or a string with a lone surrogate;
- anything but a single JSON object;
- a `null` anywhere, or a duplicate key;
- a field the message does not have;
- an optional field sent empty (`false`, `""`, `{}` or `[]`), since optional fields are left out instead;
- a header name that is not a lower-case token;
- a control character other than tab, C1 controls included, in a header value or a reason.